An online furniture shop offers a room-planning helper. Each customer's planning conversation is a separate run of the same agent, and the product has a "discard this plan" button. So far the button only hides a row in the shop's database, and the developer wants it to remove the run on Claude's side as well.

That run is a session in Claude Managed Agents: the object created from an existing agent and an environment, the configuration it runs in. The Java SDK deletes a session by ID through the `beta()` namespace:

```java
client.beta().sessions().delete(session.id());
```

The ID is the only argument, so the shop should store `session.id()` next to each plan when it creates the session. The agent is a persistent object, created once and referenced by ID, and the next customer's session uses the same stored agent ID.